Kwame, a data analyst, wants Claude Code to review a notebook crowded with printed tables. Smaller notebooks have worked well, but this one comes back with an error, and he is about to delete cells to shrink it.

For `.ipynb` files, the Read tool in Claude Code returns every cell along with its outputs. When the cells add up to more than 256 KB, or to more than the token limit for one Read call, Read returns an error instead. On Claude Code v2.1.346 or later, Claude can then read a range of cells using the `offset` and `limit` parameters, so Kwame can keep the notebook as it is and have Claude work through it in parts. One limit remains: Read refuses a notebook file over 100 MB.